Thinking titles carry beta status on each platform that offers them: the Claude API, Amazon Bedrock, Claude Platform on AWS, Claude Models on Google Cloud (both Anthropic managed and Google managed) and Microsoft Foundry. The feature streams short status lines through the Messages API while Claude thinks, and each request sends the `thinking-display-titles-2026-12-01` beta. Titles are eligible for zero data retention (ZDR), and restrictions apply to Covered Models.